**Two numbers for a cursor position**

Exactly two numbers describe where the cursor should go in a `mouse_move` call from the beta Messages API's computer toolset. The first is the distance in pixels from the left edge (x), and the second is the distance in pixels from the top edge (y). An array of any other length breaks the schema, which sets both `minItems` and `maxItems` to 2. The Claude API reference calls this array `coordinate` and defines it on `BetaComputerMouseMoveInput`.

```
coordinate: array of number
  (x, y): x pixels from the left edge, y pixels from the top edge.
  minItems: 2, maxItems: 2
```